A general partner runs several investment vehicles at once. Before a partners' meeting he wants to compare what has been distributed from each one, and he dreads looking them up one at a time.

AngelList MCP, which powers the AngelList plugin in the Claude marketplace, addresses this with a single sign-in. A fund manager authenticates one time and can then query capital accounts, distributions and documents across every vehicle of the fund, using ordinary prompts. The listing puts it this way: "Authenticate once to query capital accounts, distributions, and documents across every vehicle."

So the partner adds the AngelList plugin to Claude, completes the one authentication, and types his question about distributions. The same authentication covers a follow-up question about a capital account or a document in a different vehicle.